**"Deliverables produced" and "Task outcomes" sound like the same thing. What's the difference in a Claude smart report?**

They are two separate sections of a smart report on Claude Enterprise. Deliverables produced sorts sessions into groups according to the type of output that came out of them, for example analysis, documentation, content drafts, and code. Task outcomes shows what each session produced. Use Deliverables produced when you want the breakdown by kind of output, such as how sessions split between code and documentation, and turn to Task outcomes when your question is about what the sessions yielded.